# Decision guide: update, disable or revoke an organization's Claude API key

The Claude API's beta reference lists four `POST` endpoints that change a single API key in an organization. Each one names the key by its ID, written `{api_key_id}` in the path. Choosing among them mostly comes down to whether the key will be needed again.

**The key should stop working for now, but may be wanted later.** Use Disable API Key. It turns the key off until the key is enabled again.

```
POST /v1/organizations/api_keys/{api_key_id}/disable
```

**A disabled key is needed again.** Use Enable API Key, which turns a disabled key back on.

```
POST /v1/organizations/api_keys/{api_key_id}/enable
```

**The key should never work again.** Use Revoke API Key. Revoking turns the key off for good, and the action can't be undone.

```
POST /v1/organizations/api_keys/{api_key_id}/revoke
```

**The task is an update to the key.** Use Update API Key, which is a `POST` to the key's own path with no action word after the ID.

```
POST /v1/organizations/api_keys/{api_key_id}
```

Disable and revoke both switch a key off, so they are easy to confuse. They differ in reversibility. A disabled key has a way back through the enable endpoint, while a revoked key has none. An administrator who is unsure whether an application still depends on a key can disable it first and enable it again if it turns out to be in use. Revoking the same key would leave no such option.